Every request from a pharmacy-training quiz builder comes off one shared template, which always includes a `fallbacks` value. When a long question bank is refused, the developer wants to reuse the template and just point it at whichever model seems handy.

A retry with Resumable Messages (beta on the Claude API, header `resumption-2026-10-08`) has tighter rules. After a refusal whose `stop_details.resumption.type` is `available_on_other_model`, the new request goes out within 5 minutes with the token in `resumption.token`. It sets `model` to a model that a fallback credit retry allows, and it leaves `fallbacks` out, so the template's value has to be stripped.

Other edits are limited too. Apart from `resumption`, the request can change the fields that a fallback credit retry can change: those classed as "Can change" and those classed as "Can be removed, not added". A field in the second group may be dropped but never introduced.